**Auto-update decides the Intune app type for Claude Desktop**

An organization that has turned off automatic updates with `disableAutoUpdates` assigns the Claude Desktop `.msix` package to a device group in Intune, in device context, as a line-of-business app. An organization that leaves automatic updates on takes the other route: **Install behavior** set to **System**, Anthropic's install and detection scripts from https://downloads.claude.ai/releases/enterprise/intune/Claude-Intune-README.md, and the Win32 app type. Both routes apply to Windows rollouts of Claude Desktop on third-party (3P), where a managed configuration activates third-party inference mode.